A middle-school ELA lesson can begin and end with the same piece of writing: a short, unshared quick-write on a compelling question, revisited at the close with the prompt "how has your thinking changed, and what evidence would you cite now?" Between that Launch and that Formative Check come Close Reading, Structured Discussion, Vocabulary & Craft and the Writing Task. The pattern is the typical grades 6–8 arc, titled "Literary and Rhetorical Analysis" and scaled to each request, in the `k12-lesson-plan-creation` skill from Anthropic.